**Making sure new MCP requirements get exercised**

For a Model Context Protocol (MCP) conformance scenario to really test a proposal's new requirements, both sides of the run need to be able to negotiate the upcoming, unreleased protocol version. Support in the harness alone is not sufficient, and neither is support only in the SDK being tested. The version in question is the conformance repository's draft spec-version tag, and the rule that harness and SDK both accept it as negotiable appears in SEP-2484, created on 2026-03-27.